Developers whose code and prompts were written for Sonnet 4.x or Opus 4.1, and who want to move them to Opus 4.5, can find a plugin for that task in the Claude marketplace. It handles both kinds of material, code and prompts, with Opus 4.5 as the destination model. The plugin is marked as Anthropic verified, and its name is Claude Opus 4.5 Migration.